The ip-legal portfolio skill, part of Anthropic's claude-for-legal GitHub repository, gives only a general rule for EPO and national patents. It says their annuities, the recurring fees on these patents, are typically due annually, counted from filing or from national phase entry. Because national rules vary, the skill says the schedule must be confirmed for each jurisdiction.